# Questions product managers ask about writing PRDs with Claude Cowork

**I have a problem statement but no spec. What can Cowork do with it?**
Claude Cowork can turn the statement into a structured PRD, or product requirements document, with its open questions flagged. It works from a folder of your own files on your machine and interviews you before drafting when the prompt asks it to.

**Where is my effort best spent?**
On the inputs, which largely determine the quality of what comes back. Supply a real template, one PRD you like, and honest answers during the interview. These improve the draft more than rephrasing the prompt does.

**Can Cowork work with my other systems?**
Yes, through connectors, which let it work directly with your systems. You set them up in Cowork under Customize → Connectors, and you control permissions and access.

**Is the draft ready to send as soon as it is written?**
No. Where information is missing, Cowork makes a reasonable guess, and design review is where unchecked guesses get caught. Read the goals and non-goals (the things you decided not to do) against your interview answers. Confirm that every question flagged as open is one you did leave open. Correct whatever you did not actually decide, and then pass the PRD to design review.